# Porting checklist: from the Claude API to Claude Models on Google Cloud (Anthropic managed)

A team with a working integration on the first-party Claude API can usually carry most of it over to Claude Models on Google Cloud (Anthropic managed). Work through these checks before the move.

1. **Confirm the target.** Anthropic operates this platform. Google's Vertex AI is a separate offering, which the documentation names "Claude Models on Google Cloud (Google managed)". What Vertex AI supports says nothing about the Anthropic-managed platform.

2. **Start from the Claude API's feature list.** Availability here follows the first-party Claude API, with a short list of exceptions that includes fast mode, MCP tunnels, computer use tool versions, self-hosted sandboxes and user profiles.

3. **Remove any dependency on MCP tunnels.** They are not supported on this platform.

4. **Budget time for a sandbox worker.** Self-hosted sandboxes are in beta here, but neither `ant beta:worker` nor the SDK worker helpers are supported. You write the worker yourself against the Environments Work endpoints. It signs in with Google Cloud credentials instead of an environment key, and its sessions cannot use memory stores.

5. **Test what nobody has verified.** Managed Agents webhooks and thinking block-binding controls are unconfirmed on this platform, meaning they have not been verified as working or as missing. Try them before shipping code that needs them.

6. **Look up tracing.** OpenTelemetry tracing of API spans (destinations) is available here only if the API tracing documentation page names this platform.